The telemetry destinations beta header still works on Claude API requests that manage OpenTelemetry destinations, the OTLP endpoints that receive spans:

```
anthropic-beta: telemetry-destinations-2026-08-11
```

Requests that carry it, including those from SDK and CLI versions released during the beta, get responses with the beta's field names. Upgraded SDK and CLI versions behave differently: their methods under `beta` remain, but they send no header and return only the new names. After upgrading, move the calls out of `beta`.